**Checking a credential's vault, timestamps and archive state**

To tell whether a Managed Agents vault credential (beta, Claude API) has been archived, read `archived_at`: null means it has not been, and a date-time records when it was. The owning vault appears in `vault_id`, while `created_at` and `updated_at` hold RFC 3339 timestamps. Arbitrary key-value strings live in `metadata`, and a human-readable label, which can be missing or null, lives in `display_name`. All of these sit beside `type`, `id` and `auth` in the `BetaManagedAgentsCredential` object.

```json
{
  "archived_at": null,
  "created_at": "2026-03-15T10:00:00Z",
  "updated_at": "2026-03-15T10:00:00Z",
  "metadata": { "environment": "production" },
  "vault_id": "vlt_011CZkZDLs7fYzm1hXNPeRjv",
  "display_name": "Example credential"
}
```